A translation agency caps spending on each localization project. When a large job hits the cap, the developer assumes the work was lost, sends a stop signal to clean up, and waits for an acknowledgment from the job that never shows.

On Claude Managed Agents (beta), reaching the session budget doesn't end a workflow run, the multi-thread job an agent starts under dynamic workflows. All open runs pause and remain open. Each run that wasn't already idle gets a `workflow_run.status_idle` event.

Sending `user.interrupt` during that pause ends none of the runs. They are paused already, so no second `workflow_run.status_idle` follows, which explains the silence. To carry on, raise or remove the budget. To stop the runs, the budget must also be raised or removed first, because a `user.message` returns 400 while the session is `idle` with `budget_reached`.